A managed security provider builds one dashboard for many client companies. Its developer needs each stored record to say which original activity it came from, what kind of activity it was, and which organization it belongs to. The records are Security posture activities from Anthropic's Compliance API, converted to Open Cybersecurity Schema Framework (OCSF) 1.6.0, an open schema for security events.

Four fields answer those questions, and all four are copied unchanged on every event:

| Activity field | OCSF attribute |
| --- | --- |
| `id` | `metadata.uid` |
| `type` | `metadata.event_code` |
| `organization_uuid` | `metadata.tenant_uid` |
| `organization_id` | `unmapped.organization_id` |

The two organization identifiers go to different places. A value such as `91012d09-e48b-438e-a489-1bebfd8fa6f9` from `organization_uuid` becomes the tenant identifier, while a value such as `org_01JuY4bkwkH1x4PodBJaWmh2` from `organization_id` is kept in the `unmapped` object.